A live translation display for a conference receives Claude's streamed response as raw JSON events. The developer needs to know which events hold the words to put on screen.

In a Claude Messages API stream, text arrives in `content_block_delta` events. Each one carries the `index` of the content block that it belongs to and a `delta` object. For text, the delta's type is `text_delta` and the fragment is in its `text` field:

```json
{
  "type": "content_block_delta",
  "index": 0,
  "delta": { "type": "text_delta", "text": "Hello frien" }
}
```

As "Hello frien" shows, a fragment can end in the middle of a word, so the display appends each `text` value to what that block already holds. Checking the delta's type matters because `content_block_delta` events also carry other types, including `input_json_delta` and `thinking_delta`.